A freelance developer named Tunde has inherited a client's Webflow site from another contractor. Before quoting for repairs, he wants a list of places to check, because the client's only description is that "something is off since the redesign."

The Webflow SEO & Lead Generation – Automations.app plugin, found in the Claude marketplace, names six areas that it reviews on a Webflow site:

- CMS page templates (CMS stands for content management system)
- indexing
- redirects
- mobile performance
- forms
- tracking

For Tunde, the list turns a vague complaint into six specific areas, from how templated pages are set up to the forms and tracking. The plugin works by auditing a Webflow URL, so he would supply the client's site address and have those areas reviewed. Its listing says the purpose is to turn SEO or lead capture gaps into practical changes.